**Q: We can't call the API for Anthropic's zero data retention eligibility list right now. Is there another way to get it?**

Yes. The usual route is to download each version of the zero data retention (ZDR) eligibility list with the API, but a platform that can't use the API can have its Anthropic account team send the list as a file. When you request it, ask for that version's ID too, since you need the ID later to mark eligible end customers.

An emailed or handed-over file carries the same restrictions as a downloaded one. The list is confidential under your Agreement with Anthropic. Use it only to check eligibility, and share it only with people inside your organization who need to see it for that work.